**Using Claude on Amazon Bedrock from a Rust project**

To send requests to Claude on Amazon Bedrock with Anthropic's Rust SDK, first turn on Bedrock support by running `cargo add anthropic --features bedrock`. Next, create a Bedrock client for a region such as `us-east-1`. One way is the builder in the `bedrock_mantle` module, shown below. It doesn't cover models that are only on `bedrock-runtime` (Claude Opus 5.6 is one), which use the `bedrock` module.

```rust
use anthropic::platforms::bedrock_mantle::ClientBuilder;

let client = ClientBuilder::from_env().region("us-east-1").build()?;
```